Job seekers type things like "check out these nine employers and tell me how they compare" into a career-coaching app. Its agent plods through the companies in one long loop, and a single employer with a thick annual report can swamp it.

Both symptoms point to a multiagent session in Claude Managed Agents (beta), where a coordinator agent delegates pieces of work to subagents. It suits work that splits into independent pieces: several sources to research, many files or records to process, anything shaped like "look into N things, then summarize". It also suits a single piece that would fill the agent's context with reading.

The smallest setup is a `multiagent` block whose only roster entry is `{"type": "self"}`, so that copies of the agent each take an employer. Dynamic workflows stay enabled, with a `system` prompt line saying when to start a workflow run.